`id` is the field that a polling job matches records on in Anthropic's Safety Cases API (beta, part of the Compliance API), because results can repeat. The Safety Case list includes cases slightly older than the time sent in `updated_at[gte]`. It also returns a Safety Case again when the case closes or gets a Safety Notice, a message from Anthropic. The list of Safety Notices can repeat results too, so match those by `id` as well.